# Ad hoc notes versus planned memory files: a side-by-side comparison

Imagine two teams building the same booking system with an agent on the Claude API. Both enable the memory tool, which lets Claude keep files under `/memories` between sessions while the application stores them. Team A lets notes accumulate as work happens. Team B follows the multisession software development pattern, meant for projects spanning multiple agent sessions.

| Moment | Team A: ad hoc | Team B: multisession pattern |
| --- | --- | --- |
| First session | Coding begins at once. | An initializer session prepares the memory files before substantive work starts. |
| Scope | No file defines it. | A feature checklist defines it. |
| Project startup | Each session works it out again. | Memory holds a reference to any startup or initialization script. |
| Opening a session | The agent explores the code base. | The agent reads the memory files. |
| Closing a session | Notes may be stale. | The progress log is updated with completed and remaining work. |
| Meaning of "done" | The code has been written. | End-to-end verification has confirmed that the feature works. |

Team B's progress log tracks what has been done and what comes next. Since every session closes by updating it, the next session has an accurate starting point and need not retrace earlier decisions. Memory thereby serves as a recovery mechanism.

The last row protects the log's accuracy. Team B's agent takes one feature at a time. If the cancellation flow is coded but unverified when a session ends, it stays unchecked and appears as remaining work. Team A's notes would call it finished, and a later session could build on a flow that was never shown to work.